When the primary model is unavailable and a fallback takes over, the call can succeed while earlier reasoning is absent from it. That happens on the Claude API for any switch away from Claude Opus 5.6, because nothing else reads its `thinking` blocks. It also happens when leaving Claude Sonnet 5.6, unless the destination is Claude Opus 5.6. These rules for the 5.6 models still await direct observation. A switch in which unreadable blocks are dropped and the request goes through is termed a downgrade.